The reference ID in a Claude connector error is the value an MCP server developer includes when reporting a problem to Anthropic. Reporting is the last step. The developer first compares the message shown on claude.ai or in the desktop app with its known causes. If none of them match, the next move is to run the connector diagnostic checklist, and after that to send Anthropic the report with the reference ID.